**Our team keeps feature flags disabled. Is there any way to keep the advisor tool in Claude Code?**

Yes, depending on where you run. The advisor tool normally relies on feature flags, which Claude Code fetches from Anthropic, so it's unavailable when fetching is off. Two routes get around that.

On Claude Platform on AWS or Claude Models on Google Cloud (Anthropic managed), the tool works without the fetch as long as you're on Claude Code v2.1.300 or later. On the Anthropic API, you can still use it by setting `CLAUDE_CODE_ENABLE_DEPRECATED_ADVISOR=1`:

```bash
export CLAUDE_CODE_ENABLE_DEPRECATED_ADVISOR=1
claude
```

Outside those cases, the advisor tool stays unavailable while fetching is off.